"What did Claude do, and who asked for it?" is a question Anthropic says always has an answer when Claude works from Slack, because each use of a credential is logged. Claude also holds an account of its own in the organization's systems instead of borrowing someone's login. Both properties belong to Claude Tag, the @Claude product.